Midway through moving a real-estate listing writer from `InvokeModel` to `Converse` on Amazon Bedrock, a developer copies over the header that identified each brokerage's project and assumes the job is done.

The placement has to change. Under Enterprise Frontier Safeguards (EFS), which keeps retained prompts and responses in customer-controlled storage, each request names the end customer's Bedrock project and its linked user profile, and every API accepts those two IDs in its own way. The streaming version of each API follows the same pattern.

| API | Where the project ID goes | Where `user_profile_id` goes |
| --- | --- | --- |
| Messages | `anthropic-workspace-id` header | Body |
| `InvokeModel` | `X-Amzn-Bedrock-ProjectIdentifier` header | Body |
| `Converse` | `projectIdentifier` in the body | `additionalModelRequestFields` |

For `Converse`, the developer therefore puts `projectIdentifier` in the body and moves `user_profile_id` into `additionalModelRequestFields`. Testing matters here, since a request that names no project can be served without EFS and with no error.